**Q: I saw a webinar listed as "Opus 5.5 for Work". Is Claude Opus 5.5 actually out, and who is it meant for?**

Yes, it is out. Anthropic's on-demand webinar "Opus 5.5 for Work" announced that Claude Opus 5.5 was available, and the webinar's page called it "our most capable Opus model for everyday work." That description is Anthropic's own, and it ranks the model among Opus models for everyday work. In the session, Anthropic's team looks at what has changed in Opus 5.5 and how to use it for work, with practical use cases that viewers can start with and time set aside for Q&A at the end.